How many output tokens did a streamed reply use? With the beta Anthropic Rust SDK, the count is on the finished message, at `message.usage.output_tokens`. A command-line program can print text as each event arrives, let the loop end, and then fetch that message. The loop reads events with `stream.try_next().await?` and filters them with `event.text_delta()`, and the message comes from `stream.final_message().await?` on an accumulated stream.

```rust
let mut stream = client.messages().create_stream(params).accumulate().await?;
while let Some(event) = stream.try_next().await? {
    if let Some(text) = event.text_delta() {
        print!("{text}");
    }
}
let message = stream.final_message().await?;
let used = message.usage.output_tokens;
```